**Q: I've already built a virtual camera with the Zoom Meeting SDK. I'm guessing the microphone and screen share versions work the same way structurally. Is that a safe assumption?**

It is. The Zoom plugin's send-raw-data example (in anthropics/knowledge-work-plugins) says that all three raw-data send interfaces of the Windows Meeting SDK follow one pattern. Those interfaces are `IZoomSDKVideoSource` for the virtual camera, `IZoomSDKVirtualAudioMicEvent` for the virtual microphone, and `IZoomSDKShareSource` for the virtual share source. The steps are:

1. Implement the interface.
2. Pass it during meeting join or start.
3. The SDK calls your callbacks when it is ready to send.

The callback names differ between interfaces. The camera's start signal is `onStartSend`, for instance, while the microphone's is `onMicStartSend`.